**Q: What math does the financial-statements skill use for variances?**

The financial-statements skill in Anthropic's finance plugin (GitHub repository anthropics/knowledge-work-plugins) tells Claude to calculate a dollar variance and a percentage variance for each income statement line item. The dollar variance is the current period minus the prior period, or the current period minus budget. The percentage variance is (Current - Prior) / |Prior| x 100, so the denominator is the absolute value of the prior period amount. For margins and ratios, the change is expressed in basis points (bp), where 1 bp = 0.01%. The skill warns that it does not provide financial advice and that qualified financial professionals should review all statements before use in reporting or filings.